**Q: I planned to use the Batch API plus file uploads once we move to a HIPAA-ready API org. I know they may fall outside the BAA, but I can still call them, can't I?**

No, you won't be able to call them. On a HIPAA-ready API organization, the Batch API, the Files API (beta) and the Skills API (beta) are not covered under Anthropic's Business Associate Agreement (BAA), and they are also not accessible to HIPAA-ready API users. That is stricter than a feature that stays usable without coverage. A design for such an organization can't depend on any of these three APIs.